"Claude for Life Sciences: Accelerating Discovery from Hypothesis to Breakthrough," an on-demand webinar from Anthropic, contains live demonstrations of three Claude capabilities: hypothesis generation, protocol optimization and bioinformatics analysis. Anthropic presents these demonstrations as a way to see Claude's specialized life sciences capabilities in action, addressing actual challenges that research teams across the industry face.